On November 2, a controller at an architecture firm closes October's books and charges each department for its employees' Claude use. Rerunning the same query three days later, she finds that some early-October amounts have moved.

Her figures come from the legacy Get Per-User Cost report, `GET /v1/organizations/analytics/user_cost_report`, open to Claude Enterprise organizations with a `read:analytics` API key. Its values can be revised as late events arrive and reconciliation runs. Revisions continue until about 7 days after the end of the calendar month in which the usage falls. The window is measured from the month's end, not from the day of use, so values for October 1 can change until about November 7.

She should treat earlier pulls as provisional and fetch October again after about November 7 before finalizing chargebacks. New integrations should use `GET /v1/organizations/analytics/cost` in the Usage and Cost Analytics API.